**Q: We deploy self-hosted Claude Managed Agents 0.17.0 with Argo CD, and `dispatcher.retentionDays` is 14. Is editing it in the new release's values file enough?**

It isn't. On Kubernetes, 0.17.0 and earlier can delete files that a session still needs whenever `dispatcher.retentionDays` is more than `0`, so the old release is the one that needs the change. Set the value to `0` and apply it to the running release before you upgrade. Since Argo CD manages your deployment, roll the change out through Argo CD. The same goes for a similar tool.

```yaml
dispatcher:
  retentionDays: 0
```

One more condition affects when you can raise it again. If you've paused an agent on Kubernetes, leave the value at `0` until that agent's sessions have run again.